**Update Work Item**

Update Work Item, in the Claude API's beta Environments Work endpoints, changes a work item's metadata using merge semantics.

```
POST /v1/environments/{environment_id}/work/{work_id}
```

The `BetaSelfHostedWorkUpdateRequest` object carries a `metadata` patch. A key set to a string is upserted (inserted or updated), a key set to null is deleted, and leaving out the `metadata` field preserves the existing metadata. With placeholder keys, a patch looks like this:

```json
{"metadata": {"key_to_upsert": "value", "key_to_delete": null}}
```